`settings_not_in_effect` is the tag of a `system/informational` warning that version 0.3.330 of the Claude Agent SDK for TypeScript added. It appears when `settings`, or a user, project or local settings file, fails validation and is therefore not in effect. The same release made one case stricter: `query()` fails with an error when `settings` is a JSON string that doesn't parse.